**Q: 403 when our service posts a response to a Safety Case. I figured the platform always answers these on a customer's behalf. Are our credentials broken?**

Before you look at credentials, check who reviews that Safety Case. A platform that offers Enterprise Frontier Safeguards (EFS) to its customers on Claude Platform isn't always the one that responds. Some customers hold their own bucket and review Safety Cases from it. If the customer behind this Safety Case reviews it from their own bucket, the response is theirs to give, and the right action on your side is to leave it to them.

So the first question for a 403 error on a Safety Case response is whether your customer does the review from a bucket of their own. When they do, your service shouldn't respond to that case.